**How many encryption keys can a Claude Enterprise organization add?**

Just one, and it covers the organization as a whole. The choice is also lasting. An Owner or Primary Owner who adds an Azure Key Vault key can't undo that, detach the key, or substitute another. Data protected by the key is unrecoverable by Anthropic if the key is ever deleted. These limits describe customer-managed encryption keys (CMEK) on Claude Enterprise.